`paused_reason.error.error` holds the failed run's error on an `anthropic_beta_deployment`, the Anthropic Terraform provider's resource for a configured instance of an agent. It has 14 read-only error types: `agent_archived_error`, `environment_archived_error`, `environment_not_found_error`, `file_not_found_error`, `mcp_egress_blocked_error`, `memory_store_archived_error`, `organization_disabled_error`, `self_hosted_resources_unsupported_error`, `session_resource_not_found_error`, `skill_not_found_error`, `unknown_error`, `vault_archived_error`, `vault_not_found_error` and `workspace_archived_error`. Each type is a nested attribute.